**I match on the text of the 403 from a Compliance API project delete, but deleting a file from that same project gives different wording. What should I match on?**

Use the error code in `error.details.error_code`. For a project in the new projects experience, an organization's compliance settings, not the key's scopes, can block either of these calls:

- `DELETE /v1/compliance/apps/projects/{project_id}` on the project
- `DELETE /v1/compliance/apps/chats/files/{claude_file_id}` on one of its files

Such a refusal is a 403 with type `permission_error` and the code `organization_requires_own_api_key` or `organization_compliance_restricted`. The project delete and the file delete word their messages differently, so the code is what identifies the response. A related 403 carries no code at all, and its message can begin `Your API key can delete this kind of`.